**Local files and in-page script are one URL away**

Files on the machine that hosts the browser become readable to Claude through a single address, and another kind of address runs script in the open page regardless of `javascript_exec` being off. Network egress rules block neither. Those addresses use the `file:` and `javascript:` schemes. In the browser toolset (beta, Python and TypeScript SDKs), the SDK performs no scheme check, so the driver you supply must reject both, along with `view-source:`, `data:` and every scheme it isn't intended to open. Most drivers need nothing beyond `http` and `https`.